Before upgrading a sports-league scheduling platform, its lead engineer searches the codebase for header tricks. Several services swap in a club's own key, or strip the key, on individual Claude API calls by touching `X-Api-Key`.

Those lines need work when moving to API version `2026-10-21`. The Python, TypeScript, Go, PHP, and Ruby SDKs now send the API key as `Authorization: Bearer <key>`, so per-request code that set or removed `X-Api-Key` is aimed at a header that no longer holds the client's key.

The swap is the risky case. In Python, TypeScript, Go, and PHP, putting another key in a request's `X-Api-Key` doesn't replace the client's key any more: both keys go out. For a one-request key, Python, TypeScript, PHP, and Ruby set `Authorization` to `Bearer ` plus that key, and Go passes `option.WithAPIKey(otherKey)`.